**Q: Could someone give me concrete numbers? I send 1920x1080 screenshots and 1075x1520 scanned pages to a Claude model from before 4.7, and I assumed the scans pass through untouched since both sides are under 1568.**

Both get resized. Claude models other than 4.7 and later use the standard image tier, which allows a 1568 px long edge and 1568 visual tokens, counted as `ceil(width / 28) * ceil(height / 28)`.

Your 1920x1080 screenshot becomes 1456x819. Scaling to the edge limit would suggest 1568x882, but that size needs 56 × 32 = 1792 tokens, which is too many.

The 1075x1520 scan becomes 924x1307. Its sides are short enough, yet it costs 39 × 55 = 2145 tokens, so the token limit forces the downscale.